Four field types appear when Claude lists the fillable fields of a PDF with Anthropic's pdf skill: "text", "checkbox", "radio_group" and "choice". Each entry of the resulting JSON list records one of these as its `type`, along with a unique `field_id` and a 1-based `page` number, and the general format adds a bounding box named `rect`. In the anthropics/skills GitHub repository, the script that writes this list is run from the FORMS.md directory as follows:

```
python scripts/extract_form_field_info.py <input.pdf> <field_info.json>
```